Jonas, a mobile developer, signs in to the Claude desktop app with his company's Microsoft Entra ID account. Before starting a coding session from the app, he files a ticket asking for a separate AWS key and the address of the company's Bedrock proxy.

He needs neither. His company runs Claude Desktop on 3P with identity provider sign-in for Amazon Bedrock (Claude Desktop 2.7032.0 or later). In that setup the app sends the user's identity-provider token to a proxy at `inferenceBedrockBaseUrl`, and the proxy calls Amazon Bedrock with its own AWS credentials. Claude Code sessions started from the app use that same user token, as `AWS_BEARER_TOKEN_BEDROCK`, and the same proxy URL. The sign-in Jonas already completed in the app therefore covers those sessions.